**2,800 read plus 4,000 written makes 6,800**

A client runs `npm audit`, appends 2,800 tokens of output as a tool result, and resends the history. Claude reads that output for the first time, thinks, and asks to run `grep -rn "eval(" src/`, generating 4,000 tokens along the way. In this illustration from Anthropic, the countdown drops by 6,800, from about 95,000 to about 88,200. New content plus generated tokens is the per-request cost under `task_budget`, the advisory allowance that the Claude API offers in beta with the header `task-budgets-2026-03-13`.